# Code review: hand-edited MCP server lists for Claude Code

A teammate edited the per-project lists that Claude Code keeps in `~/.claude.json` for MCP (Model Context Protocol) servers. Only the two lists are excerpted here. `tracker` is a server defined in the project's `.mcp.json` that is still awaiting approval.

```json
"enabledMcpServers": ["tracker"],
"disabledMcpServers": ["computer-use", "Slack"]
```

**Comment 1: `tracker` in `enabledMcpServers` does nothing.** That list is an opt-in for built-in servers that default to off, with `computer-use` as an example. Claude Code ignores a regular server added there.

**Comment 2: approval uses different keys.** You appear to want `tracker` approved. Approval of servers defined in a project's `.mcp.json` is governed by `enabledMcpjsonServers` and `disabledMcpjsonServers`. Despite the similar spelling, those have no relation to `enabledMcpServers` and `disabledMcpServers`.

**Comment 3: `computer-use` in `disabledMcpServers` is also ignored.** It is a default-off built-in server, so `enabledMcpServers` is the list that applies to it. Claude Code reads exactly one of the two lists per server, which means neither can cancel an entry in the other.

**Comment 4: check the connector's name.** `disabledMcpServers` is the right list for a claude.ai connector that Claude Code fetches itself. It is the opt-out list that also serves user-configured servers, plugin servers, organization servers from managed settings, and default-on built-in servers, and Claude Code skips connecting to whatever it names. When the per-project `/mcp` toggle disables a connector, though, it records the display name:

```json
"disabledMcpServers": ["claude.ai Slack"]
```

**Requested change.** Drop `tracker` and `computer-use` from these lists, and disable the Slack connector from `/mcp` so that Claude Code writes the entry itself.